**Q: "Client tool" just means a tool I wrote the schema for, right? So `text_editor` must count as something else?**

Not quite. In Claude Platform's tool use, "client" describes where the operation runs, which is your application. It says nothing about who wrote the schema. The client category holds two kinds of tools: user-defined ones, where you supply the `input_schema`, and ones whose schemas Anthropic defines, such as `text_editor` and `bash`.

So `text_editor` is a client tool. Anthropic decided its shape, but when Claude calls it, the Claude API response carries `stop_reason: "tool_use"` and a `tool_use` block. Your code has to carry out the operation and reply with a `tool_result`. Tools that Anthropic actually runs, such as `web_fetch` and `code_execution`, are called server tools.